**Claude on Google Cloud: is it always AnthropicVertex?**

*I've been telling colleagues that Google Cloud means `AnthropicVertex` in the Anthropic Python SDK. Someone said there's a second class. Were they right?*

They were. Claude Models on Google Cloud comes in a Google managed form and an Anthropic managed form, and each has a separate client class and pip extra.

For Claude Models on Google Cloud (Google managed), run `pip install "anthropic[vertex]"` and import:

```python
from anthropic import AnthropicVertex
```

For Claude Models on Google Cloud (Anthropic managed), run `pip install "anthropic[google_cloud]"` and import the beta client:

```python
from anthropic import AnthropicGoogleCloud
```

Check which offering your project uses before installing, and keep the underscore in `google_cloud` when you type the extra's name.